**Recovering a coding conversation after an accidental clear**

A developer who wipes a coding conversation by accident, then closes and reopens the app, can still get that conversation back. Restarting does not remove the option to reverse the clear. This recovery applies to coding conversations in the Claude desktop app, and Anthropic added it during the week of December 7–11, 2026, under the changelog item "Get back a conversation you cleared."